`performance-insights` and `catalog-listings` are two merchant flows that the `/add-commerce-flow` command of the commerce-builder plugin (anthropics/commerce-agents) can add. For `performance-insights`, starter evals pin that figures follow a snapshot or metrics read (`calls_one_of`) and that no segment appears that the data cannot produce. For `catalog-listings`, they pin that an edit is staged after `get_listing` (`staged_change_kinds`) and never applied (`no_applied_changes`). Staging and applying are separate tools: `stage_listing_update` and `apply_change`.